**Should my system prompt explain the `browser_state` JSON so that Claude can parse it?**

There's nothing for Claude to parse, because the JSON never reaches it. In the Claude API's browser use tool (`browser_toolset_20260801`), `browser_state` is a content block that your application puts in a tool result to report which tabs exist. The API takes the block's `tabs` list, plus any download entries in its `state_changes` field, and renders them into the text that Claude reads.

The division of labor is fixed. Your application runs the browser and is the source of truth for the open tabs. Claude refers to a tab by its `tab_id`, for example when calling `switch_tab`. The API converts your structured report into text.